A confirmation that use is internal only is part of the form that a company completes when a software vendor sends it to apply to Anthropic, because approval through the vendor covers nothing beyond that use. What the company stands to gain on Claude requests through the vendor's product is twofold: a data retention exemption and, where the vendor supports it, Enterprise Frontier Safeguards, which is in beta. Both depend on Anthropic approving the application from the vendor's link.